**Four mistaken beliefs about fallback credit tokens**

With fallback credit (a Claude Platform beta, header `fallback-credit-2026-07-01`), a refusal can carry a token that a retry on a fallback model redeems for a cache credit. Each belief below leads to a bug or a surprise on the bill.

**"A successful retry means the credit applied."** Success and credit are separate. Read `usage.fallback_credit.status`. The value `not_applied` means no credit, and `reason` names the check that failed. Even `redeemed` covers only what the first model read from its cache.

**"Any model will take the token."** The retry's model has to be a permitted fallback model for that specific refusal. With any other model, the API returns:

```text
fallback_credit_token: is not valid for model `{model}`
```

Choose a permitted fallback model, or keep your model and drop the token.

**"Equal JSON bodies always match."** Betas count too. A beta that is present on only one of the two requests can fail the match, and the message is the same one that a body difference produces. It's also worth confirming that the bodies really are equal, because code that removes thinking blocks breaks the match.

**"One of the two retry forms always works."** A token can be sent with the original body or with the refusal's assistant content appended, yet some tokens work with neither. That happens when server tools ran and the request also set an output format or forced a tool. Discard the token when both forms are rejected. The retry without it isn't free of consequences: the server tools run again and are billed again, so your caller should be shown that cost or the error.